After an hour of working through sales spreadsheets with Claude, a financial analyst wants a one-page visual summary for her director. She wonders whether she must upload everything again somewhere else and re-explain her findings.

She doesn't have to, according to Anthropic product designer Nate Parrott's July 24, 2026 article on Claude Design, the beta tool for creating visuals with Claude. If you ask for a design in the middle of a conversation, Claude builds from the files and analysis already in that conversation. It also references your memory, projects, and skills. When a design depends on outside information, connectors and web search work too. Parrott lists this under the practice "Give Claude your real context." The analyst can simply ask for the one-pager in the same conversation where the spreadsheets and her analysis already sit.